Locking and cooldowns are built into the shell scripts that orchestrate one Claude Code memory plugin. The processing itself is written in Python and covers three jobs: extracting sessions, summarizing them and consolidating the results. This split, with Python for the pipeline and shell for orchestration, describes what is included in the Remember plugin on the Claude marketplace.